**Q: I asked for `claude-opus-5-5`, but `response.model` says `claude-opus-4-8`. Did the SDK ignore my parameter?**

If your Python client has `BetaRefusalFallbackMiddleware` installed with `claude-opus-4-8` in its list, that result is expected. Client-side fallback (beta) retries a refused request on another model, so the model that answers can differ from the one you requested. The response names the model that actually served it, and `fallback` blocks mark the handovers, as they do with server-side fallback. For a regular call, read `response.model`. For a stream, take it from the final message:

```python
response = stream.get_final_message()
print("Served by", response.model)
```

Here `stream` is the object opened with `client.beta.messages.stream(...)`.